**Q: What makes policy-diff suspect a rule might not be in force?**

Step 0 of the policy-diff workflow, in Anthropic's regulatory-legal plugin, is to confirm that a rule is actually in force before comparing it with any policy. The skill names three red flags. The first is an applicability or compliance date that passed more than 30 days ago with no confirmation that it wasn't delayed. The second is a rule that is more than 12 months old. The third is a politically contentious final rule, flagged because major rulemakings are frequently challenged. Any of these prompts Claude to check the rule's status before going further.